**Q: Another team wants to depend on my Claude Code plugin with a range like `~2.1.0`. I bump `version` in `plugin.json` on every release, so I figured they're covered. Is there anything else I have to do?**

Bumping the manifest isn't enough for a git-hosted plugin; you also need to tag your releases. A version constraint, meaning the semantic-version range a dependent plugin declares, resolves against git tags on the repository that hosts the plugin being depended on. Tags are what give the other team's `~2.1.0` something to match.

Name each tag `<plugin-name>--v<version>`, for example `secrets-vault--v2.1.0`, and create it with `claude plugin tag --push` from the plugin directory. Tag-based resolution applies only to git-backed sources, not to `npm`, `archive`, or `command` sources.